The `labels` array inside `purview_sensitivity_labels` (Compliance API, beta for Claude Enterprise) holds one entry per Microsoft Purview sensitivity label. Each entry has `label_id`, the label's GUID. `entra_tenant_id`, `set_at`, `has_protection`, and `label_name` can be `null` or absent. Because `label_name` is the name stored in the file and can differ from the display name, list your labels in Microsoft Purview to map IDs to display names.

```json
{
  "label_id": "1e5447a7-0548-4856-b1af-4c253c3ad016",
  "entra_tenant_id": "f44a5b26-9898-45b5-9cf1-e62a1a758d3c",
  "set_at": "2026-09-30T14:02:11Z",
  "has_protection": false
}
```